All winter, Claude's daily summary reached a Seattle clinic's scheduling team in Slack at 9am. The week after the clocks went forward, it began arriving at 10am. Marcus, the office manager, suspects someone edited it.

Nobody had to. The summary is a Claude Tag routine, a job that Claude runs on a schedule, and a routine runs at a fixed UTC time. Each daylight saving change therefore shifts its local time by an hour, in the same direction the clocks move. A routine running at 9am Pacific moves to 10am after the clocks go forward, or to 8am after they go back.

The fix is to ask Claude to reschedule the routine to the local time wanted, naming the routine and the timezone:

```text
@Claude move the standup summary to 9am Pacific
```

The next clock change will shift it again, so Marcus will need to repeat the request then.